**Does a tool that I write myself plug in the same way on the Messages API and on Claude Managed Agents?**

No. Custom tools, meaning tools that you define and your application runs, are available on every Claude model, but the two APIs connect them differently. The Messages API works per request: you list the definitions in the top-level `tools` parameter, Claude's response contains `tool_use` blocks, and you send the results as `tool_result` blocks in the next request. Managed Agents works per agent: you declare each tool on the agent with `type` set to `"custom"`, and the exchange happens through events. A call arrives as `agent.custom_tool_use`, and you reply to an allowed call with `user.custom_tool_result`.